**Confirming in Python that an MCP pin took effect**

Proof that a pin worked is the absence of a listing block from the second response. The Python SDK code below uses the Claude API's MCP connector (beta) with `claude-opus-5-6`. It calls a remote Model Context Protocol server unpinned, copies each tool's name, description and input schema, repeats the request with that list, and prints the block types, which no longer include `mcp_tool_listing`.

```python
import anthropic

client = anthropic.Anthropic()

def ask(toolset):
    return client.beta.messages.create(
        model="claude-opus-5-6",
        max_tokens=1024,
        betas=["mcp-client-2026-09-15"],
        mcp_servers=[{
            "type": "url",
            "url": "https://example-server.modelcontextprotocol.io/sse",
            "name": "example-mcp",
            "authorization_token": "YOUR_TOKEN",
        }],
        tools=[toolset],
        messages=[{"role": "user", "content": "What tools do you have available?"}],
    )

first = ask({"type": "mcp_toolset", "mcp_server_name": "example-mcp"})
listing = next(block for block in first.content if block.type == "mcp_tool_listing")

pinned = [
    {
        "name": tool.name,
        "description": tool.description,
        "input_schema": tool.input_schema,
    }
    for tool in listing.tools
]
second = ask({"type": "mcp_toolset", "mcp_server_name": "example-mcp", "tools": pinned})
print([block.type for block in second.content])
```